To inspect what the MCP tunnel chart will put on a Kubernetes cluster before installing it, render its manifests to a file. For Anthropic's chart version 2.1.0 (MCP tunnels on Claude Platform are in research preview), `helm template` does this:

```bash
helm template mcp-tunnel \
  oci://us-docker.pkg.dev/anthropic-public-registry/charts/mcp-tunnel \
  --version 2.1.0 \
  -n mcp-tunnel \
  -f values.yaml > rendered.yaml
```

That command needs a `values.yaml`. A starting copy holding the chart's default settings comes from `helm show values`, run earlier and then edited:

```bash
helm show values \
  oci://us-docker.pkg.dev/anthropic-public-registry/charts/mcp-tunnel \
  --version 2.1.0 > values.yaml
```